A mobile developer's preparation commands install dependencies flawlessly on her laptop. When she starts a Claude Code cloud session, the setup script, which runs after the repository is cloned, fails at the package install step.

A common cause is the cloud environment's network access level, the setting that decides what internet access a session gets. If the package registry isn't allowed at that level, the install fails and the script exits with a non-zero status.

She checks which level her environment uses. **None** blocks the public registries of package managers, so installs from them can't succeed. **Limited** with **Allow package managers** checked covers most package managers, though not necessarily every one. After switching to **Limited** and checking that box, she starts a new session so the setup script runs again.